Can an internal tool file a request for a higher limit on behalf of a Claude Enterprise member? It cannot do so through the Spend Limits API, since such requests come only from the member clicking **Request more usage** in claude.ai. Once created, the request waits in `pending`, where each member may have at most one, and ends in one of two terminal statuses, `approved` or `denied`. The API calls this object a spend limit increase request and reports its state in the `status` field.